# Timeline of a session: what Claude Code 2.1.268 changed at each stage

The following stages trace a Claude Code session from launch to finish and show where version 2.1.268 altered the experience.

**Launch.** The "N MCP servers need authentication" startup notice used to appear at every launch. It now announces each server once. Startup is also faster in projects with `.claude/workflows/` scripts, because listing the scripts no longer parses each one.

**Returning to earlier work.** With `--continue` or `--resume`, the conversation appears immediately instead of waiting for SessionStart hooks.

**When memory is truncated.** The MEMORY.md truncation warning became more specific. It states how many lines were cut and where the cut starts.

**First message after resuming.** Sending it no longer re-reads the whole transcript.

**Mid-session plugin change.** Installing, enabling or disabling a plugin in the `/plugin` menu takes effect when the menu closes, so `/reload-plugins` is no longer required afterwards. In the VS Code extension, the Manage plugins dialog applies installs, enables, disables and uninstalls to open sessions without a restart.

**Session end on a self-hosted runner.** If the runner was started with the new flag below, the session's per-session directories under `<base-dir>/_sessions/` are deleted when the session ends. The flag is off by default, so this deletion has to be turned on.

```bash
claude self-hosted-runner --remove-session-state
```